A release engineer drafts changelogs through a shell script that talks to Claude with cURL. Sessions run long, each request uploads everything said so far, and there is no SDK in the pipeline to offer a convenience object.

Message threads, a beta of the Messages API, need no helper. A thread keeps the conversation on the server for a short time, so later requests carry only new messages. With cURL, add this header to every `POST /v1/messages` request of the thread:

```
anthropic-beta: message-threads-2026-08-12
```

Include a `thread` field each time: `"thread": {"type": "create"}` first, then `"thread": {"type": "continue", "previous_message_id": "<previous response id>"}`. With an SDK's ordinary `create`, the beta goes in `betas` instead, as in Python's `betas=["message-threads-2026-08-12"]`.

Skipping the SDK's thread helper moves two jobs to the script. It must store the whole conversation itself, and replay it in a new create request when the thread can't be continued.